The Claude 4.6 model family, which Anthropic's May 13, 2026 computer and browser use guide lists as Opus 4.6, Sonnet 4.6 and Haiku 4.5, has two API image limits. The long edge of an image can be at most 1568 pixels, and the total pixel count can be at most 1.15 megapixels. An image that exceeds either one of these limits is downscaled internally before the model sees it, so a screenshot has to satisfy both to arrive unchanged.